**Q: Under what conditions does Claude Code's `sec-default` mod get seated, and where does it sit relative to other plugins?**

`sec-default` is the Claude Code mod (a plugin built on a hooks module and shipped inside the binary) that shields an organization's settings and policies from the plugins a person installs. It is seated outermost in any of these cases:

- the machine has managed settings or a managed-mcp.json;
- the organization is a Team or Enterprise organization;
- the HIPAA mod, `hipaa-default`, is on, in which case `sec-default` sits right behind it.

Once seated, it stays in place from then on for the session. All of this holds unless the managed `prependPlugins` setting says otherwise.